**Claude for commerce: an introduction**

Claude for commerce is an open-source blueprint for building commerce agents on Claude, published on GitHub as `anthropics/commerce-agents`. It defines two agents. The shopping agent serves customers inside your app. The merchant agent serves whoever runs the store, which may be the business's own operations staff or the sellers on its platform. Anthropic offers the blueprint as a reference implementation that you fork and adapt. It is neither a supported product nor a hosted service.

The blueprint has three parts. First, each agent has a working implementation on three runtimes: the Messages API, the Claude Agent SDK, and Claude Managed Agents. Second, there are runnable examples for retail, travel, telecom, and entertainment, each pairing a customer storefront with a merchant portal over fictional data. Third, a Claude Code plugin scaffolds the same design against your own systems.

Several design ideas underlie the agents: a single agent with skills, UI components as tools, safety enforced by the harness, prompt caching, memory, and evals. The engineering post "A guide to the anatomy of effective commerce agents" explains how and why the agents are built this way, while the repository holds the code, setup instructions, and safety documentation.

The retail example is a concrete illustration. Its storefront runs search, comparison, plans, cart, checkout, and memory using the built-in components. Its portal offers a daily digest, staged restocks and listing fixes, and the analysis delegate (the merchant agent's optional helper for read-only queries) working over a SQL view.